**Briefing: the OneSignal plugin in the Claude plugin marketplace**

**What it is.** A plugin that onboards a developer's own app onto OneSignal from within Claude Code. Its listing sums up the scope in three tasks for coding agents: install the OneSignal SDK, set up push credentials, and verify that a real notification reaches the user's device.

**What happens in a run.** The user points Claude at a project. According to the listing, four things follow:

- The project's platform is detected.
- The OneSignal SDK, the library that links the app to OneSignal, is installed and initialized.
- Push credentials are set up.
- A real test notification is sent to the user's device.

The last item serves as the plugin's proof. The run does not end at installation; it goes on to demonstrate that the integration works by sending an actual notification.

**What a team must have ready.** The listing gives four requirements:

| Requirement | Detail |
|---|---|
| OneSignal account | A free account |
| App ID | The user's own App ID |
| REST API key | Set as an environment variable |
| Python | Version 3.7 or newer |

**Points to check before a trial.** Confirm that the installed Python is at least 3.7, and that the REST API key is available as an environment variable, since that is the form the plugin asks for. Have a device on hand, because the final check depends on a real notification arriving there.